**Q: I remember that dropping a `managed-mcp.json` onto a self-hosted runner host makes sessions crash at launch. Is that still the case?**

That was true of older releases. Before Claude Code v2.1.229, self-hosted sessions on a runner host carrying the enterprise managed MCP file exited at startup with this message:

```
You cannot dynamically configure MCP servers when an enterprise MCP config is present
```

From v2.1.229 on, the session doesn't exit for this reason. Claude Code skips the MCP servers delivered by Anthropic's control plane, including claude.ai connectors, with a few exceptions, and writes a warning to the session child's stderr. If you still see the error, check the Claude Code version on the runner. Self-hosted environments are in public beta on Team and Enterprise plans.